Shortly before a renewal call, an account manager needs the whole picture of a customer whose history is scattered across several systems. Later that week, her director wants to know which deals are slipping.

Anthropic's internal sales team plugin for Claude Cowork, built by Jared Sires and described in Anthropic's June 5, 2026 article, is anchored by two skills that match these needs. `/customer-context` pulls a 360-degree account view in about 90 seconds across the connected sources: Salesforce, Intercom, Gong, Google Calendar, Gmail, Google Drive and BigQuery. `/pipeline-management` surfaces at-risk deals, forecasting guidance and progression recommendations. Both belong to the plugin's set of 20-plus skills, which Anthropic's sellers get by installing it.